**Token endpoints on private addresses**

A token endpoint may sit on a private address only when its host is the same as that of the authorization server's issuer URL. Wherever it sits, it uses `https` and has no query. An administrator preparing for workload authorization grants from a self-hosted Claude Managed Agents deployment publishes it as `token_endpoint`, beside the exact `issuer` and the grant type in `grant_types_supported`. All of this goes in metadata served with no redirect, in RFC 8414 or OpenID Connect form.